**What to recheck in a vision pipeline leaving a 4.x model**

Higher token usage and misplaced coordinates can both follow an upgrade from Claude Haiku 4.5, Claude Sonnet 4, Sonnet 4.5 or Sonnet 4.6. A photo of 2,000×1,500 pixels consumes roughly 2.5 times the tokens it did before. Points or bounding boxes rescaled with the old numbers can be wrong, and the API gives no error to flag it. Both effects trace back to Claude Sonnet 5.6's limits for each image: the long edge goes from 1,568 to 2,576 pixels, and visual tokens go from 1,568 to 4,784.